**Timeline: INC-2016, a fictional incident in Anthropic's On-Call Kit**

The GitHub repository anthropics/oncall-kit keeps made-up incident threads as test fixtures in `test-fixtures/corpus/threads/`. One of them, `INC-2016.md`, is dated 2026-05-30 and is labeled "FICTIONAL — test fixture" in its heading, so it does not record a real outage. It is written as a short chat thread between an alert bot and one responder, Priya Shah, and it covers a whole incident in seven messages.

1. **Alert, 22:24.** alerts-bot posts that `mq-stall` is firing and points readers to #ci-alerts.
2. **Acknowledgement.** Priya Shah replies "on it."
3. **First evidence.** She turns to the `mq.depth` panel and the coordinator logs, and the thread gives her search command:

   ```
   grep 'lease\|lock' coordinator.log
   ```

4. **Deploy check.** Using the releases feed, she checks whether a deploy touched the coordinator in the window.
5. **Root cause.** Her finding is "coordinator deploy left stale lease; queue frozen."
6. **Fix.** She clears the lease.
7. **Resolution, marked +27m.** She reports that metrics are back to baseline and resolves the incident.

The repository that holds this thread is the On-Call Kit, which puts Claude in a team's incident channel. When an alert fires, Claude investigates and posts a first-pass diagnosis with a link behind every claim, and a human decides what to do. In the invented INC-2016 thread, Claude does not appear, and the human responder carries out the investigation and the fix herself. The kit is a reference implementation that is not maintained and does not accept contributions.